A pet adoption matcher needs its agent to open a shelter's main site and each branch's subdomain, without admitting lookalike names that merely end in the same letters.

Anthropic's example URL policy for the browser toolset, in beta in the Python and TypeScript SDKs, shows the pattern. Its `is_allowed()` function (`isAllowed()` in TypeScript) permits `about:blank` in any letter case, plus `example.com`, `iana.org`, and their subdomains over `http` and `https`. A host passes when it equals an allowed name or ends with a dot followed by that name, so `www.example.com` passes and `badexample.com` fails. These Python lines are the core, where `parts` is the parsed URL:

```python
ALLOWED_HOSTS = ("example.com", "iana.org")

host = parts.hostname or ""
listed = any(host == name or host.endswith(f".{name}") for name in ALLOWED_HOSTS)
return parts.scheme in ("http", "https") and listed
```

Swap in the shelter's domain, and remember that the example isn't production grade.